Reading a cloud session transcript, a nonprofit's developer finds a hash and a file path in the spot where a newsletter body should be. She wants her internal viewer to show the actual text.

This is how a Compliance API remote session transcript (Claude Enterprise organizations only) records text that Claude sent to a connector through a file, which happens in some organizations. The `tool_use` block's `input` holds `sha256:<hash>:<path>` in place of the long argument. The `tool_result` then ends with one entry for each reference:

```text
[Text from file sha256:<hash>:<path>]
(the text that was sent)
```

The viewer can match each reference to its entry but must tolerate gaps. An entry can be missing when the call was denied, the user stopped Claude mid-run, the text was edited before sending, or the session ran on a self-hosted runner pool. File uploads and attachments use such references and get no entry.